Domino's India, the India-only ordering plugin for Claude, splits its tools into two groups by sign-in requirement. Menu browsing and store lookup may work without sign-in; the Claude marketplace listing says "may", which is not a guarantee. Every transactional tool and every personal-data tool requires an OTP-authenticated session, that is, a session in which the user has signed in with a one-time password (OTP).